# Direction of connection: where the MCP client lives

An MCP (Model Context Protocol) integration has a client that opens a connection and a server that accepts it. In Claude Managed Agents, a beta feature on the Claude API and Claude Platform on AWS, the location of the client determines what your network has to expose.

With the MCP connector, the client is on Anthropic's side. The connection starts outside your network, so the server needs an HTTP endpoint that Anthropic can reach, either directly or by way of an MCP tunnel.

A self-hosted sandbox allows the opposite arrangement. The worker, which is the process you run to serve tool calls, acts as the MCP client, and the server's tools are declared on the agent as custom tools, meaning tools that your own code runs. Nothing outside your network has to connect inbound to the server. Data still travels outward, however: Anthropic receives the tool definitions declared on the agent, the input of every call, and whatever result the worker posts.

From the model's side, a wrapped tool is an ordinary custom tool. The agent emits `agent.custom_tool_use`. If the call is allowed, the worker in your sandbox passes it to the server across its open MCP session. The server's response then goes back as `user.custom_tool_result`.

That session is established when the worker starts, against the same server whose tools were declared on the agent, and a single session stays open until the worker exits. The prebuilt component for this job is `EnvironmentWorker`, which exists only in the Python, TypeScript, and Go SDKs.